If the latest response vanishes from the history after a mid-loop parameter change in Java, the Claude API's beta tool runner is behaving as designed. Supplying new parameters from the loop body turns off the automatic append for that turn. The runner drops the message it had just yielded and sends exactly the parameters it was given on the following iteration. The call with this effect is `runner.setNextParams()`. To look at the current values instead of replacing them, use `runner.params()`:

```java
long current = runner.params().maxTokens();
```